**A larger window for long sessions on big codebases**

When a Claude Code session runs long and involves a large codebase, a 1 million token context window can be used, provided the chosen model supports that size. Not every model does, so the model selection determines whether the window is on offer. Sonnet 5 and later have it by default, for example. Claude Code calls this capability extended context.